Buying credits in the Claude Console is the starting route on the Claude API for anyone the other two routes do not cover. Those two are claiming the monthly API credits of a Claude Max, Ultra, or Team plan, and asking sales about a trial during an enterprise evaluation. A developer who fits neither case buys at least $5 USD of credits on the Billing page (`platform.claude.com/spending/billing`). No free alternative exists, since the Claude API has no free tier, no self-serve trial, and no free credits for new accounts.